IBISWorld's plugin for Claude provides eight tools, as shown on its Claude marketplace listing:

- `fetch_metadata`
- `fetch_chapters`
- `search_company`
- `search_industry`
- `search_industry_region`
- `search_procurement`
- `search_business_environment`
- `search_segment_benchmark`

Two of the tool names begin with `fetch_`, and the other six begin with `search_`.